When is it time to shut down the original Compose project of a Claude Enterprise MCP tunnel after starting a second one on the same Docker Compose host? You need three pieces of evidence, in order. The replacement proxy has logged `mcp-proxy listening`. The replacement tunnel client has logged `relay authenticated` and never `at capacity`. Tool calls from Claude have produced a `request completed` line with status `200` or `202` in the replacement proxy's log, and none failed. These are the three checkpoints of the no-gap change.